**What is a Research Desk agent supposed to flag when it writes up a company's revenue breakdown?**

The `edgartools-sec-data` skill in anthropics/cwc-workshops, which guides agents reading SEC filings with the `edgartools` Python package, tells the agent to report segment and geography revenue alongside the consolidated figure. On top of that, it asks for two call-outs. The first is any region or segment whose revenue moved more than about 20% year over year. The second is any customer-concentration disclosure, which filings usually phrase as "one customer accounted for X% of revenue". The 20% threshold is approximate, written in the skill as "~20%".